A developer building an invoice-reconciliation agent wants a cheap model to do the routine work while a stronger one weighs in on the plan. Her first request comes back as a 400 error mentioning two model names.

She is using the advisor tool (beta, header `advisor-tool-2026-03-01`), which lets an executor model consult an advisor model mid-generation. A Messages API request names them in separate places: the top-level `model` field selects the executor, and the `model` field inside the tool definition selects the advisor. This Python tool list makes Claude Opus 5.6 the advisor:

```python
tools = [
    {
        "type": "advisor_20260301",
        "name": "advisor",
        "model": "claude-opus-5-6",
    }
]
```

The two models have to be a valid pair. When they aren't, the API answers with a `400 invalid_request_error` that names the pair, so she should check both fields and choose an advisor her executor accepts.